# Five Misconceptions About Streaming from Claude

**"Showing text requires a switch over event types."** In the Claude API's TypeScript SDK it does not. A listener on the `text` event receives the delta string alone, meaning the newly generated fragment, and spares the code from sifting `content_block_delta` events:

```typescript
stream.on("text", (delta) => process.stdout.write(delta));
```

**"The first words are in the event that opens the block."** Over raw HTTP, the Claude API streams Server-Sent Events (SSE), and there a text block opens empty: `content_block_start` holds `"content_block":{"type":"text","text":""}`. Words follow in `content_block_delta` events, each with a payload like `"delta":{"type":"text_delta","text":"Hello"}`.

**"`message_stop` explains why the reply stopped."** Its data is `{"type":"message_stop"}` and nothing more. The explanation sits in `message_delta`, under `delta.stop_reason`, where a value such as `"end_turn"` appears.

**"Streaming hides the token count."** Usage information is delivered in `message_delta` too. Note its position: `usage` stands next to `delta` at the top level of the JSON, and is not nested within it.

```
event: message_delta
data: {"type":"message_delta","delta":{"stop_reason":"end_turn"},"usage":{"output_tokens":12}}
```

Parsed into a variable `data`, this event gives `data.delta.stop_reason` as `"end_turn"` and `data.usage.output_tokens` as `12`.

**"An agent with a custom tool loop has to give up streaming."** An agentic loop is code that calls Claude, runs the tools Claude asks for and calls Claude again. Written by hand in TypeScript, such a loop can stream by pairing `stream()` with `finalMessage()`, the method that returns the complete message. The name for this combination is the Streaming Manual Loop.